**Q: After switching to `mcp-client-2026-09-15`, I see `mcp_tool_listing` blocks in Claude's responses, and my `content[0]` lookup isn't getting what it expects. Should I strip them out?**

A: Skip them when reading, but keep them in the history. That beta pins the tool list for the MCP connector, through which Claude calls tools on a remote MCP server. Send it in place of `mcp-client-2025-11-20` on every request, and pass each assistant message back unchanged, `mcp_tool_listing` blocks included. Code that reads `content[0]` has to step past those blocks.

Pinning matters because on Claude Opus 5.6, Claude Sonnet 5.6, Claude Fable 5.2 and Claude Mythos 5.2, a change to a server's tools counts as a history edit and can make the next request return a 400. The beta is available on the Claude API and Claude Models on Google Cloud (Anthropic managed).